Five tools make up the list for one patent research plugin in the Claude marketplace on claude.com. Two of them have patentability triage in their names: `start_patentability_triage` and `get_patentability_triage`. The remaining three are `natural_language_patent_search`, `get_patents` and `find_similar_patents`. The plugin that supplies this set of tools is the Clerq MCP.